# Postmortem: batch jobs failed after a CI move

**Summary.** A team with a Claude Platform organization moved its continuous integration runners to a new network. Calls to the Claude API from those runners began to fail, although the code and credentials were unchanged.

**Symptom.** The Messages API answered with HTTP 403, error type `permission_error`, and this message:

```text
Your IP address isn't in this organization's allowed range.
```

**Cause.** The organization had IP allowlisting (beta) turned on. Under this feature Anthropic compares the public IP address of each covered request with the organization's list of ranges and denies any request whose address isn't allowed. The new network's public address was missing from the list.

**A dead end.** One engineer switched the runners from an API key to a Workload Identity Federation token, a short-lived credential used in place of a key. The failures continued, because the allowlist applies to both credential types on Messages, Message Batches, Token counting, Models, Files, and Skills. It applies equally to the Claude Managed Agents endpoints Agents, Sessions, Environments, Vaults, and Memory stores, though not to the agents themselves or to networking in the Claude Managed Agents runtime.

**A second obstacle.** The Admin API can change the list, but the team's script ran on the new network with a key that covers only this organization. The allowlist covers the Admin API and the Compliance API for such keys, so that call was rejected too. Claude Console UI access is restricted in the same way.

**Fix.** An organization admin connected from an already listed network and added the new range in settings. Since one list serves the whole organization, every project on the new runners was covered by that single change.